A contractor setting up infrastructure for a dog-walking app has one afternoon of cluster access and nothing real to point Claude at. He needs a throwaway target to check the plumbing end to end.

For testing MCP tunnels on Claude Platform (research preview) with the Anthropic Helm chart, a minimal Python server does the job. A sample `hello-mcp` Deployment runs this code, and a `hello-mcp` Service exposes port 9000:

```python
from mcp.server import MCPServer

mcp = MCPServer("hello-server")


@mcp.tool()
def hello(name: str = "world") -> str:
    """Say hello to someone."""
    return f"Hello, {name}!"


if __name__ == "__main__":
    mcp.run(transport="streamable-http", host="0.0.0.0", port=9000, stateless_http=True)
```

The Deployment uses the `python:3.13-slim` image and installs the `mcp` package at startup. With both resources applied in the `mcp-tunnel` namespace, he sets the route in `values.yaml`:

```yaml
gateway:
  config:
    routes:
      echo: http://hello-mcp:9000
```